**Two roles for AI at the Patrick J. McGovern Foundation, compared**

Anthropic's case study on the Patrick J. McGovern Foundation (PJMF) says the foundation treats AI as both an operational enabler and a programmatic lever. It also describes two dimensions along which PJMF envisions AI transforming philanthropy over the next several years, one operational and one centered on grantees' missions.

| | Operational dimension | Mission dimension |
|---|---|---|
| Focus | How foundations run their own processes | How grantees use AI in mission-driven work |
| Example | Grant Guardian, PJMF's Claude-powered tool for reviewing nonprofit finances before grants are awarded | Training other funders to evaluate grant proposals that incorporate AI, and a Learning Hub with workshops and materials for nonprofits |
| Stated aim | Greater transparency and strategic consistency in an industry that often lacks standardized processes | A philanthropic sector that can confidently support innovative approaches to social challenges |

One destination is shared by both roles. In the case study's words, PJMF "is creating a future where all philanthropic organizations—regardless of size or resources—can make more informed decisions and support innovative solutions to the world's most pressing challenges."

The foundation's method for getting there, as Anthropic reports it, keeps humans in the loop: PJMF builds AI tools to add to human expertise, not to stand in for it. The case study credits that philosophy with putting sophisticated analysis within reach of organizations of every size, including those without large technical teams. Sabra Williams, IT Manager at the United Way of Greater Philadelphia and Southern New Jersey, said Grant Guardian generates a financial report "that's easily interpretable to all, even those without an extensive finance background."